**Claude Code says a write left my memory index over its read limit. Did the note fail to save?**

No, the write went through. When Claude updates `MEMORY.md`, the auto memory index, and leaves it over 200 lines or 25KB, Claude Code saves the change and then returns an error that starts like this:

```text
Error: this write left the memory index at MEMORY.md at 214 lines, over its 200-line read limit.
```

The problem is on the reading side. Content past the limit is dropped whenever the index loads, and the rest of the message warns that entries at the end are already invisible to readers. In this 214-line case it tells Claude to rewrite the file to under 140 lines by keeping one line per entry, moving detail into topic files, and merging or dropping stale entries.